**I heard the Apify plugin for Claude is just a single scraping skill. Is that right?**

No, it contains more than that. The Apify plugin includes five skills and one agent. The skills are `apify-actor-development`, `apify-actorization`, `apify-generate-output-schema`, `apify-sdk-integration` and `apify-ultimate-scraper`. Only the last of these is the scraper you may have heard about. Three others deal with building, converting and describing Actors, which are Apify's serverless cloud programs, and `apify-sdk-integration` adds Apify to an existing application. The single agent is named `apify`, and it routes requests to the appropriate skill or MCP tool.